A mobile developer has a release due Friday, and the network team says the gateway in front of Amazon Bedrock won't be repaired until next week. Meanwhile, Claude Code rejects her streaming responses because the gateway changes their content-type from Bedrock's `application/vnd.amazon.eventstream`.

Claude Code offers a stopgap for this period. Setting this environment variable suppresses the Bedrock content-type check while the gateway is being fixed:

```text
CLAUDE_CODE_DISABLE_BEDROCK_CONTENT_TYPE_GUARD=1
```

She should know what she is trading. The variable only hides the error. Claude Code doesn't decode a binary body under a rewritten header, so those requests fall back to a slower non-streaming path. The lasting fix is still the network team's job: the gateway has to pass the `InvokeModelWithResponseStream` response body and its `Content-Type` header through unmodified.